**Self-test: sessions in Claude Managed Agents**

Decide whether each statement is true or false, then read the answer. All of them concern the Managed Agents beta (`anthropic-beta: managed-agents-2026-04-01`), where a session is created from a saved agent.

**1. A finished session can only be archived.**
False. Sessions support both `DELETE /v1/sessions/{session_id}` (DeleteSession) and `POST /v1/sessions/{session_id}/archive` (ArchiveSession). Agents are the ones that lack a delete. The other four session operations are ListSessions (`GET /v1/sessions`, paginated), CreateSession (`POST /v1/sessions`), GetSession (`GET /v1/sessions/{session_id}`) and UpdateSession (`POST /v1/sessions/{session_id}`).

**2. A session's `budget` cap can be reduced after creation.**
True, with a condition. UpdateSession moves an existing cap in either direction, as long as the new figure exceeds the list cost already consumed.

**3. A session that has consumed $20 of list cost can have its cap set to "2000".**
False. The amount is in cents, which makes "2000" exactly $20 (just as "500" is $5). A value equal to the consumed cost does not exceed it.

**4. A tool result is delivered through UpdateSession.**
False. Tool results and user messages are events, and both are posted with SendEvents at `POST /v1/sessions/{session_id}/events`.

**5. The event stream includes live previews by default.**
False. `GET /v1/sessions/{session_id}/events/stream`, a server-sent events (SSE) stream, adds the live-preview `event_start` and `event_delta` events only when the client opts in.

**6. Previews can be requested for thinking as well as for messages.**
True. The opt-in parameter is written `event_deltas[]=agent.thinking` for the former and `event_deltas[]=agent.message` for the latter.